Where should an organization place an agent so that it has context? How is a task written so that it goes well? How does a team progress from single requests to work the agent runs by itself? For Claude Tag, which teams add to their Slack channels, those three questions are the subject of the Claude Academy resource "Best practices for using Claude Tag".